Marcus runs a market research team whose Slack channel needs Claude to open many different websites. He created a wide-open environment at claude.ai/code, but it never shows up when he tries to choose it for the channel.

He built it in the wrong place. Environments created at claude.ai/code belong to an individual account and never appear in the picker for Claude Tag, Claude working in Slack on Team and Enterprise plans.

Claude Tag starts at the Trusted access network level, a documented set of package registries and developer hosts. For broader access, create an organization-shared environment from the Cloud environments page in Organization settings and give it a more permissive level; Full access allows any domain. Then pin that environment on the scope, meaning the place whose settings should use it, such as the research channel or its workspace.